**Showing the description of a newly created task**

An interface built on the TypeScript Agent SDK has two places to get a new task's description. The first is the description that Claude Code saved, returned from v2.1.317 onward as `task.description` in the output of the `TaskCreate` tool, beside `id` and `subject`. The fallback, for when that optional field is missing, is the streamed `tool_use` input. Models other than Claude Opus 4.7, Claude Sonnet 4.6, Claude Haiku 4.5 and earlier ones get `TaskCreate` only by opting in, as of Claude Code v2.1.268 (SDK v0.3.268).

```typescript
function describeTask(output: TaskCreateOutput, fromToolUseInput: string) {
  return output.task.description ?? fromToolUseInput;
}
```